Halfway through linking his inbox to Claude, a freelance translator named Tomás stops at Google's sign-in consent page. It lists permission to send email, and he pictures messages going to clients without his knowledge. The page is Google's OAuth screen, shown during authentication for Claude's Gmail connector, and it mentions sending because Claude can indeed send, reply to, and forward emails from Gmail.

By default, Claude asks for explicit approval before each of those actions, so Tomás gets to say yes or no every time. That default holds outside Auto mode, the mode in which actions can run without a prompt. On Claude Team and Enterprise plans there is another layer: owners decide whether members can allow these actions to run without asking each time.